Priya runs dozens of throwaway scripted Claude Code sessions to tidy test fixtures, and none of them is worth returning to. She wants them kept out of her list of past conversations.

The `CLAUDE_CODE_SKIP_PROMPT_HISTORY` environment variable fits, since it is an intentional opt-out for ephemeral scripted sessions. When a session starts with it set, Claude Code writes no transcript or prompt history for that session. The session won't appear in `--resume`, `--continue`, or up-arrow history. Claude Code confirms the state with a notice below the input box:

```text
Transcript saving is off — CLAUDE_CODE_SKIP_PROMPT_HISTORY is set · --resume will not find this session; if unintended, unset it and restart
```

Because Priya set the variable on purpose, the notice needs no action. She should leave it unset for any session she may want to reopen.